# Case Note: Why `breakdown-diagnosis` Writes a Draft

In Anthropic's Claude for Manufacturing plugin, the `breakdown-diagnosis` skill does not update a maintenance ticket itself. It prepares a draft, and the technician applies it. The plugin's custom-connector skill ties this design to what is known about Limble CMMS, a maintenance management system.

Limble falls outside the four connectors that the plugin supports, but the vendor publishes its own hosted MCP (Model Context Protocol) server at `mcp.limblecmms.com`. Authentication uses an API client ID and secret. After connection, Claude can reach four kinds of data: assets, maintenance work orders, maintenance history and PM (preventive maintenance) schedules.

What remains uncertain is writing. The custom-connector skill reports that write scope for closing out or updating work orders isn't confirmed in Limble's public setup guide. It does not say that writing is impossible, only that the connection should be planned as read-only and that this ceiling should be stated up front. The draft-and-apply behavior of `breakdown-diagnosis` follows from that plan. Should write access turn out to be available, the skill counts it as "an upgrade, not a redesign."

The Limble setup also shows how the plugin divides work between a skill and a person. A Claude skill produces artifacts and does not stand up or host infrastructure: it handles the research, thinking and writing, while a person performs the privileged action. With Limble, the privileged action is credential handling. A Limble admin generates the client ID and secret in Limble's admin settings, and they are entered in connector settings rather than in the conversation. The custom-connector skill describes this division as the approval boundary used throughout the plugin and as what makes a connector skill safe to ship.